**Accepting or rejecting a spend limit increase request**

Rejecting a spend limit increase request and accepting one give different result types in the Anthropic TypeScript SDK. A rejection yields a `SpendLimitIncreaseRequest`, and an acceptance yields an `IncreaseRequestApproveResponse`. Both are POST requests to /v1/organizations/spend_limit_increase_requests/{spend_limit_increase_request_id} with /deny or /approve appended. The methods carry the same names, `deny` and `approve`, on `client.organization.spendLimits.increaseRequests`.

```ts
client.organization.spendLimits.increaseRequests.deny(spendLimitIncreaseRequestID, { ...params })    // -> SpendLimitIncreaseRequest
client.organization.spendLimits.increaseRequests.approve(spendLimitIncreaseRequestID, { ...params }) // -> IncreaseRequestApproveResponse
```